**When to leave out the memory tool**

The memory tool on the Claude API lets an agent write notes to persistent external storage, such as files under `/memories`, so it can track progress across tasks and sessions. It should be skipped when every session is meant to start fresh. A user-facing chatbot whose conversations should be independent of one another has no need for cross-session persistence, and giving it memory would carry over state that the builder does not want.